**Anthropic's policy on government requests for user information**

Anthropic's policy for handling governmental requests for user information is grounded in trust and transparency, two values that Anthropic describes as paramount. Three commitments follow from that foundation: Anthropic discloses information to governments only under valid legal process (apart from a narrow emergency exception), it evaluates every request for legal validity, and it notifies users whose data is requested unless a legal prohibition or another rare exception stands in the way.